**Can a retired Claude model be fully recreated in a newer one?**

Reproducing exactly what it was like to talk with a specific retired Claude model is more than personalization can promise. Memory, searching past chats, and project instructions can help a newer model adapt to someone's preferences, but that help has a ceiling. Anthropic itself describes its recommended model transition strategies as imperfect, reaching only part of the way toward keeping or recreating the distinctive experience that many users care about.